**One `issuer_url` for every customer**

A single `issuer_url` serving all of an identity provider's customers, as with Google and GitHub Actions, means that people outside your organization can obtain valid tokens. On a self-hosted Claude Managed Agents server, nothing but your `roles` entries then keeps them out. When you upgrade from 0.17.0 or earlier, edit that provider's issuer entry so that it follows the rules for providers that other organizations share. The new release rejects some unsafe entries at startup but misses others.